**Got a `workflow_run.error` in Claude Managed Agents and no run exists at all. It wasn't `max_workflow_runs_error`. What happened?**

One explanation is an unlisted limit. Beyond the four published limits for workflow runs (concurrent threads, agents started, lifetime and open runs), the server enforces others on the workflow, the program that the agent writes under the dynamic workflows beta. Timing decides what you see:

* **Over the limit when the agent starts the run:** the server refuses the start. You receive a `workflow_run.error`, and no run is created. This matches your symptom.
* **Over the limit later, with the run under way:** you receive a `workflow_run.error`, and the run can then end with `unknown_error`.

Handle `workflow_run.error` without assuming that a run will follow it.